**Am I right that Garner Health couldn't run the research-heavy parts of its Claude Code workflow until auto mode existed?**

Yes, that is what Garner's platform engineering manager reports. Evan Magnussen told Anthropic, in an article dated August 7, 2026, that the research-heavy stages of Garner Health's standardized software development lifecycle weren't possible before auto mode. Auto mode is the Claude Code setting where a classifier judges each action and blocks potentially harmful ones, so the agent doesn't stop for approval on every command. Magnussen described permission management before auto mode as a tedious cycle of hand-curating approved command lists and watching piped commands get rejected.